**Q: Is there a way to redact a single version of a memory on Amazon Bedrock, or can I only work with whole memories?**

A single version can be targeted. The Claude API on Amazon Bedrock has a beta endpoint called Redact a Memory Version, which acts on one memory version inside a memory store. A memory version is one entry in a memory's history that records a single change and who made it. The route is:

```
POST /anthropic/v1/memory_stores/{memory_store_id}/memory_versions/{memory_version_id}/redact
```

Put the ID of the store and the ID of the version in the path. Once the version is redacted, you can still retrieve it, but its `content`, `path`, `content_size_bytes`, and `content_sha256` come back as `null`.